"Make me a new Word memo from this model, then close the old deck," types Priya, a consultant, into the Claude sidebar in Excel. She expects a fresh document to appear by itself.

That request runs into a limit of working across Microsoft 365 apps with the Claude for Excel, PowerPoint, Word, and Outlook add-ins. Claude cannot create, open, close, or switch files directly. The files and the add-ins have to be open already, with the cross-app feature turned on.

So the file handling falls to Priya. She creates a blank document in Word, activates the Claude add-in there, confirms that "Let Claude work across files" is on in Settings, and then asks Claude to draft the memo using data from her open workbook. She closes the old deck herself. The setting is on by default for Pro and Max plans and off by default for Team and Enterprise.